**Forty questions about one wiring diagram**

*I run a list of prompts against a single diagram through the Claude API, and my script base64-encodes it for each one. Feels wasteful. Is there a better pattern?*

There is: upload the diagram once to the Files API and keep the `file_id` that comes back. Each later message references that ID in its image block, using a source of the form `{"type": "file", "file_id": ...}`, instead of resending the base64 data. You also skip the encoding overhead. This is the recommended route for any image used repeatedly.

The exception is a base64-only platform. On Amazon Bedrock and Claude Models on Google Cloud (Google managed), file references aren't available, so the encoded diagram goes in each request.